A revenue operations specialist has call recordings in Gong, deals in Salesforce, tickets in Zendesk, a spreadsheet from a trade show, and a wish to include some material from the web. He needs one place where Claude can work with all of it.

The Rippit plugin lets Claude bring in data through several routes. Pre-built integrations cover tools such as Gong, Salesforce, Zendesk, Intercom and Snowflake, among others. CSVs and other files can be brought in directly. Data can also arrive through Rippit's bulk ingest API. Targeted web content comes in through Exa. For this specialist, the Gong, Salesforce and Zendesk data would use the integrations, the trade show spreadsheet could go in as a CSV, and the web material would come through Exa.